A typo sent a catering company's Claude invitation to the wrong mailbox. The developer's only fix so far has been a follow-up email asking the stranger to ignore it, and the link still works.

In Claude Enterprise, the Admin API endpoint `DELETE /v1/organizations/invites/{invite_id}` withdraws a `pending` invite and deactivates the link in the invitation email. It requires an Enterprise Admin API key with the `write:members` scope. With the Python SDK:

```python
client = anthropic.Anthropic()

deleted_invite = client.organization.invites.delete("invite_01QrStUvWxYzAbCdEfGhIj")

print(f"id: {deleted_invite.id}")
```

The invite's state matters. If the recipient has already joined, the invite is `accepted` and the request returns 400; the remedy then is to remove the member instead. An `expired` invite can't be withdrawn either and also returns 400. An "undo" button in the catering tool therefore belongs only on pending invites.